A custom label such as a department name won't show up in a Claude Code cloud session's OpenTelemetry data if it was exported from the environment's setup script, as in this line:

```bash
export OTEL_RESOURCE_ATTRIBUTES="department=engineering"
```

The setup script runs as its own Bash script ahead of Claude Code's launch, and whatever it exports disappears when it finishes. To make the label arrive, define `OTEL_RESOURCE_ATTRIBUTES` next to the rest of the session's `OTEL_*` variables.